**Decision Guide: Does the Ivo Plugin for Claude Fit the Task?**

The Ivo plugin in the Claude marketplace connects Claude to contracts held in Ivo. The questions below match common tasks against what the plugin's listing says it does and requires.

*Do you meet the requirements?* Three conditions apply: a paid Ivo account, Intelligence access on that account, and permission to the relevant contract rooms. The connection itself is made with the workspace's MCP URL and OAuth.

*Do you want answers about contracts, with evidence?* The plugin fits. It supports exploring contracts, asking contract questions, comparing terms, and retrieving extracted data accompanied by supporting quotes.

*Do you want a new AI field?* The plugin fits here too. It creates AI-field definitions through Ivo Assistant in rooms you can access.

*Are some field values missing?* The plugin can extract the missing values in accessible rooms, again through Ivo Assistant.

*Do you want to redo a value that already has an answer?* The extraction passes over it, because existing answers are skipped.

*Do you want to change or remove a contract, or revise a field definition that already exists?* The plugin does not do this. Contracts and existing field definitions are neither edited nor deleted.